**Q: I'm new to Claude Tag. How do I see which GitHub repos a Bundle lets Claude work with, and is the answer the complete picture?**

Call Get Bundle Repositories in the Claude Tag beta API:

```
GET /v1/organizations/claude_tag/bundles/{bundle_id}/repositories
```

A Bundle is a set of grants that an organization attaches to Slack channels or workspaces. This endpoint returns the GitHub repositories to which the Bundle grants Claude write access or read-only access, listed by their current names.

The response is not always complete, because two kinds of access are left out. Access to a personal account's repositories is not returned. Access that Claude's GitHub App cannot use now is not returned either.